**`elst_`, `wrkspc_`, `uprof_`: which do I send where?**

Two are inputs and one is the output when you onboard an end customer to Enterprise Frontier Safeguards (EFS, in beta) on Claude Models on Google Cloud (Google managed).

The `elst_` value identifies Anthropic's eligibility list, which you download to check the customer. It goes into the profile creation call as `eligibility_list_id`. That same call takes your default Anthropic workspace's ID as `workspace_id`.

What comes back is a user profile whose ID starts with `uprof_`. Save it, because it travels with every request you make for that end customer, in the `anthropic-user-profile-id` header. The Python SDK sets that header from the `user_profile_id` parameter.